A lab technician packaged a skill with a compiled converter, an Excel workbook and a `.tar.gz` of samples. Claude Desktop saved it, and he told his manager that the whole bundle had been vetted.

That conclusion goes too far. In Claude Desktop on third-party (3P) with skill scanning on, version 20.3155.0 or later saves a skill that contains compiled programs, Word, Excel, or PowerPoint files, databases, or archives such as `.tar.gz`. From version 20.10192.0, the same holds for an uploaded plugin. The scan can't open these files, so the model that runs it sees at most their names. Nobody has checked what is inside the converter, the workbook or the archive, and Claude can run a program among such files during a session. The successful save says nothing about the contents of those three files.